Scenarios can be both created and deleted through a matched pair of tools, `create_scenario` and `delete_scenario`, in the Ravio MCP, Ravio's compensation data integration for Claude. Modelling band scenarios is one of the uses Ravio names in its Claude marketplace listing. Deletion extends beyond scenarios: the listed tools also include `delete_band_group`, `delete_band_location` and `delete_bands`, which brings the count of names starting with `delete` to four.